# Rollout checklist: where copied data ends up in Claude Desktop on 3P

Four managed settings in Claude Desktop on 3P (third-party deployments) move or restrict user data.

**Cookies: `builtinBrowserDataImportEnabled`, since 20.12914.0.** After confirming on their computer, users choose a browser and sites, and the built-in browser opens those sites signed in. Claude may use them as the user, subject to the same site policy and safety check. Saved data for the chosen sites comes along from Chrome-based browsers. Firefox is the only cookie option on Windows. Disabling the key removes nothing: the cookies last until expiry or until the user clears the browser's data.

**Codes: `builtinBrowserSignInCodesEnabled`, since 20.10192.0.** In the built-in browser and Claude in Chrome, Claude can locate a one-time code in connected apps such as email and offer it for the user's approval. The code persists in the chat and in any logs holding the chat. Sites known as banks or payment sites are excluded, as are the sign-in services of Google, Apple, Microsoft, Okta, Auth0 and GitHub. Users can always enter a code themselves. The Admin Console offers neither browser key.

**Export zips: `claudeAiImport.exportEnabled`, default false.** It works only with import enabled and leaves `/export` uncovered. Sessions, projects and files, memory, scheduled tasks, saved skills, uploaded plugins, non-live artifacts, some preferences, and local MCP server commands can be inside, passwords and API keys included. Handle the zip as sensitive data.

**Import origins: `claudeAiImport.allowedOrganizationUuids`.** Once set, users import only by sign-in and only from the listed Claude.ai organizations. It narrows `enabled`, enables nothing itself, and leaves `automatic3pImport` alone. An empty or unreadable list removes the import offer; a null or empty string is treated as unset. Setting `otlpDesktopLogLevel` to `info` delivers each import's report, with its organization ID, to your OpenTelemetry collector.